**Onboarding note for a developer joining a Java project that calls Claude**

Welcome to the team. Here is the orientation you need before opening our Claude integration code.

Start with scope. The Java SDK gives us the Claude API and, as a beta capability, tool use with annotated classes. The Agent SDK is not yet available for Java, so please don't go looking for its classes or write tickets that depend on it.

Everything we import begins with `com.anthropic`, and the segment after that tells you what kind of type you are looking at:

- `client` and `client.okhttp` hold the clients.
- `models.messages` holds request and response types for non-beta calls.
- `models.messages.batches` covers the Batch API.
- `models.beta` contains the beta flags.
- `models.beta.messages` has the types for the beta endpoint.
- `core` supplies JSON types.
- `errors` defines the exceptions.

You will meet the first and last entries on your first day. The client classes are `AnthropicClient` and `AnthropicOkHttpClient`, and their imports use the prefixes `com.anthropic.client` / `com.anthropic.client.okhttp`. When a call fails and you want to handle a specific kind of failure, catch one of the typed exceptions, meaning exception classes named for the error they represent. These three are examples:

```java
import com.anthropic.errors.AnthropicServiceException;
import com.anthropic.errors.NotFoundException;
import com.anthropic.errors.RateLimitException;
```

The `errors` package has further exception classes beyond those three. If you need a class that none of our code uses yet, check the package list above before spending time fetching the SDK's own code over the network.